**Q: With Claude's server-side fallback, I only pay for the answer I actually get back, right? I don't stream, so I never even see what the first model wrote before it gave up.**

Not quite. In server-side fallback (the Claude API beta that retries a refused request on another model), the attempt that answers is billed, as you expect. An attempt that began writing and then declined partway through is billed as well.

Skipping streaming doesn't change that. A non-streaming response leaves out the partial output, but those tokens still count toward the bill. One request can therefore carry charges for two attempts, each at the prices of the model that ran it. Check `usage.iterations` in the response, which records the tokens of every attempt.